A supplied CA, meaning a certificate authority and private key that you hand to a Claude Enterprise MCP tunnel deployment, is stored where operators can reach it. On Kubernetes, anyone able to read the namespace's Secrets can read the key. On Docker Compose, the same goes for anyone able to read `data/`. Create a CA for that one tunnel and never use your company CA. The procedure for replacing your own CA puts the key in the deployment, so it applies only to installs that supplied a CA and its key.